**My helper pulls the answer string out of each Claude response, shows it, and pushes that same string into the history. Any danger with compaction switched on? TypeScript SDK.**

There is. Compaction is the Claude API beta (Fable / Mythos 5/5.1/5.2, Opus 4.6+, Sonnet 4.6+) that summarizes earlier context on the server. When it runs, the response includes a `compaction` block, which must be preserved and passed back on subsequent requests. A history built from the answer string drops that block.

Separate what you display from what you store. Extract the text for the screen, and save the whole content array:

```typescript
messages.push({ role: "assistant", content: response.content });
```

Compaction triggers automatically when input reaches the trigger (150K tokens by default), so store the full array on every turn.